**Our Lambda function and ECS task run under different IAM roles. Could one Anthropic federation rule ending in `role/*` cover both?**

It would cover both, along with every other role you have. In a Workload Identity Federation rule for the Claude API, a `subject_prefix` of `arn:aws:iam::123456789012:role/*` matches every IAM role in that AWS account. Any principal able to assume any matching role can then obtain a federated Anthropic token.

Pin the full role ARN instead, in the form `arn:aws:iam::<account>:role/<role-name>`, and leave off the trailing `*` so that other roles in the account don't match:

```json
"subject_prefix": "arn:aws:iam::123456789012:role/inference-worker"
```